Multiplying an employee's bare hourly wage by overtime hours is the shortcut Claude is instructed to avoid when a user asks how much back pay or unpaid overtime is owed, or asks anything that depends on the FLSA "regular rate." The instruction comes from the wage-hour-qa skill in the employment-legal plugin (Anthropic's claude-for-legal repository), which says the shortcut commits the two most common errors the skill was built to catch. For these questions it supplies a dedicated scaffold, labeled Step 2a.